`collector-queries` is a skill in the Better Stack plugin for Claude that supplies metrics queries, which the plugin's listing calls "proven", for Better Stack Collector sources. A Collector source is one whose Platform in the source tool is "Collector". The queries include per-host `node_*` metrics along with per-container and per-service `container_resources_*` metrics.